A school district's curriculum lead, Ben, has finished a Claude project for lesson planning and has a list of thirty teachers' email addresses. His district is on the Team plan, and he doesn't want to invite people one at a time.

Project sharing, available on Team and Enterprise plans, handles both cases. Ben opens the project and clicks "Share" to the right of the project name. He can add individual members by name or email, or copy and paste the whole list of addresses for bulk sharing. The teachers receive an email notification and find the project in their "Shared with you" tab. If Ben later wants anyone in the district to find it, he can share with "Everyone at [your organization]," which makes the project discoverable in the "Organization" tab.